Alan, an IT administrator at a retail chain, is asked to hook a brand tool up to the many places where company documents live. He wants to know which connection covers the most ground and which platforms need no connector installed.

In Tribe AI's Brand Voice plugin for Claude Cowork, Notion AI Search serves as the federated discovery engine, meaning a single search that reaches other platforms. According to the plugin's README, one API searches 8+ platforms via connected sources. The Notion MCP connector is at `https://mcp.notion.com/mcp` and federates across connected Google Drive, SharePoint, OneDrive, Slack and Jira, which is why the quick start recommends it.

Google Drive and Slack are also native Claude integrations, so they need no MCP connector. They become available as tools when the user connects them in Claude Desktop or Cowork.